Three event coordinators are planning an offsite in a Slack group DM, a direct conversation among several people, and Rosa wants Claude to help there. She wonders whether the cost will land on her own seat, and whether Ben, who is in Slack but not in the company's Claude organization, can ask questions too.

Claude Tag, Claude's Slack product for Team and Enterprise plans, handles group DMs like channels on both points. The work bills to the organization's usage balance, the amount an Owner funds for usage-billed work, rather than to Rosa's seat. Any restriction that an Owner has set on who can use Claude also applies. If the Owner limited use to people in the Claude organization, or on Enterprise to specific roles, Ben is excluded in the group DM just as he would be in a channel.